Claude Fable 5.2 and Claude Mythos 5.2 are priced alike: $8 USD per million input tokens, $40 USD per million output tokens, and $0.20 USD per million tokens for prompt cache reads. All three prices are lower than on Claude Fable 5.1 and Claude Mythos 5.1. Those earlier models charge $10 USD for input, $50 USD for output, and $0.25 USD for prompt cache reads, each per million tokens.